A score from 1 to 10, accompanied by notes on specific issues, records how well an agent followed a skill during a run. Four checks are made: whether the explicit instructions were followed, whether the skill's provided tools and scripts were used, whether chances to leverage skill content were missed, and whether steps absent from the skill were added unnecessarily. Each transcript in a blind comparison is scored this way in step 4 of the skill-creator plugin's Post-hoc Analyzer agent.